**video_mgmt_file and video_mgmt_videos scopes**

`video_mgmt_file:write` and `video_mgmt_file:write:admin` are Zoom classic OAuth scopes with exactly one associated API, Upload file for video management. `video_mgmt_videos:read` and `video_mgmt_videos:read:admin` likewise have only one, List all videos, and are described as "View videos information". All four appear under Zoom Video Management in the classic scopes reference of the Zoom plugin, which is in Anthropic's `knowledge-work-plugins` GitHub repository.